**Q: How many subscription endpoints does the Zoom plugin's Commerce reference list, and can any of them change data?**

There are five, and every one is a GET request. The Zoom Commerce API reference, `commerce.md`, sits in the rest-api skill of the partner-built Zoom plugin in the anthropics/knowledge-work-plugins GitHub repository. It groups endpoints by tag, and the Subscription tag holds these operation IDs:

- `getAllSubscriptions`
- `getSubscriptionDetails`
- `getSubscriptionVersions`
- `getAllTrialSubscriptions`
- `getTrialDetails`

The first three cover subscriptions, and the last two cover trials. No POST or PATCH operation appears under this tag. The file describes itself as an endpoint inventory mirroring Zoom's official API Hub OpenAPI document, and it advises checking the API Hub operation page for exact scopes before implementation.